A community radio station has an agent assemble the overnight playlist, and the producer asked for finished sessions to be put away. The developer currently catches any refusal and repeats the call without limit.

On Claude Managed Agents, the stream's `session.status_idle` event arrives slightly before the queryable status updates, so a bounded poll fits better. In TypeScript:

```ts
let s
for (let i = 0; i < 10; i++) {
  s = await client.beta.sessions.retrieve(session.id)
  if (s.status !== 'running') break
  await new Promise(r => setTimeout(r, 200))
}
if (s?.status !== 'running') {
  await client.beta.sessions.archive(session.id)
}
```

The loop tries at most 10 times, 200 ms apart, and exits on the first status other than `running`. A session still running after roughly 2 seconds is not archived; it is left to settle or is escalated. The status check does not cover open workflow runs, which need to end before the archive.